**Changing a UTF-16 big-endian file, or a file with NUL bytes, in Claude Code**

Some files need to be changed through a shell command in Claude Code, and that command has to preserve the encoding the file already has. A request such as "make this change with a shell command and keep the file's encoding" covers it. Use this route when Claude Code displays `File is UTF-16 big-endian (it starts FE FF), which these tools cannot write`, or when it displays `File has NUL bytes in its first 8 KB`.